Hundreds of activity entries scroll past in the admin view of a stargazing-night planner on Claude Platform. Its developer wants to highlight only the ones that mean a person at Anthropic looked at the app's data, and she has been guessing at keywords to match.

The value she needs is the event type `anthropic_access`. Access Transparency, the feature that records when someone at Anthropic views your data, delivers each record as an `anthropic_access` event in the Compliance API Activity Feed. The feature must be on for the workspace, and the Compliance API must be on for her to read the events.

An `anthropic_access` event means that someone at Anthropic viewed the data, and the reason codes explain why. Access Transparency doesn't cover every piece of data in an organization, so these events appear only for access within its coverage.